# Troubleshooting: sign-in and import problems in Claude Desktop for Claude for Government

The entries below apply to Claude Desktop connected to Claude for Government, including the import that copies chats and projects from Claude for Government Web (the web app).

**Sign-in works, but the model picker shows nothing.**
The model picker lists the models your organization gives you. When it is empty, ask your organization's owner to check your access.

**The Import & export page is missing from Settings, or it says import is off.**
First confirm that the app is up to date. If it is and the page is still missing or still reports that import is off, the administrator should contact their Anthropic representative.

**The computer is on a network that blocks `downloads.claude.ai`.**
Claude Desktop has to download a component for the import. On such a network, administrators should deploy the offline installer, which is described under Installer and packaging in the Windows fleet checklist.

**Your work email in Claude Desktop differs from the one you used on the web app.**
The import has two account requirements: you had an account on Claude for Government Web, and that account's work email address matches the one on your account in Claude Desktop. Different addresses do not meet the requirement.

**The import failed.**
Run it again; the import only copies data. If the failures continue, ask your administrator.

**The import finished, but something is missing.**
Take this to your administrator as well.